A stock photography agency has a back catalog of uncaptioned images. Nobody is waiting on any single caption, yet the developer's script calls Claude Sonnet 5.6 one image at a time at the regular price. The projected job is 80 million input tokens and 12 million output tokens, and the manager wants the figure lowered.

The Batch API is the fit, because batch requests to Claude Sonnet 5.6 get a 50% discount. The discount covers input and output tokens alike. Against the base price of $2 input / $10 output per million tokens, batch work comes to $1 and $5.

At base price the catalog costs $160 for input plus $120 for output, or $280. Submitted through the Batch API with model ID `claude-sonnet-5-6`, the same token counts cost $80 plus $60, or $140.